The Radix Underwriting plugin for Claude includes four skills: `create-deal-from-docs`, `expense-benchmark`, `occupancy-forecast` and `rent-roll-compare`. Each one works with a Radix deal. The first creates the deal, the second benchmarks its operating expenses, the third projects its occupancy, and the fourth reports what changed between two of its rent rolls, a rent roll being a property's list of units, leases and rents.